`CLAUDE_CODE_DISABLE_ARTIFACT=1`, set on a runner in a Claude Code self-hosted environment, keeps the Artifact tool disabled regardless of the organization setting. This matters for egress rules, because `*.frame.claudeusercontent.com` on port 443 is needed only when the Artifact tool is available for sessions in the organization. Whether the tool is available by default varies by plan. Self-hosted environments, which run cloud sessions on your own runners, are in public beta on Team and Enterprise plans.